**What happens under the hood once a Claude Code dynamic workflow starts? Why would it beat a single agent's answer?**

Claude first builds a plan dynamically from your prompt, divides it into subtasks, and fans those out to subagents running in parallel. Each result is checked before being folded in, so what you return to is one coordinated answer. The checking is adversarial: some agents attack the problem from independent angles, others try to refute what those agents found, and the run keeps iterating until the answers converge. Anthropic credits that process for workflows reaching results that a single pass can't.